A medical monitor for a chemotherapy study finds that the draft never says which toxicities would cap the dose or when the dose should change. Section 6.1.2 (Dosing and Administration) of the FDA Clinical Protocol Template in Anthropic's anthropics/healthcare clinical-trial-protocol skill treats the first gap as mandatory: "The protocol must state explicitly the dose-limiting effects that are anticipated." The second is conditional. If applicable, the protocol should state the conditions under which a dose change will be made, particularly failure to respond, or toxic or untoward changes in stipulated indicators. The template's example of such an indicator is white blood cell count in cancer chemotherapy. He asks the team to list the expected dose-limiting effects outright and to write the dose-change conditions against named indicators.